On September 5, 2025, Anthropic launched rate limit charts, placing them on the Usage page of the Console (renamed the Claude Console later that month). The charts let developers monitor two things over time: how much of their Claude API rate limits they were using, and their caching rates. Both measures were presented as trends across time.